Before adding a fixed thinking budget to an existing tool-use request on Claude Platform, a developer should check four fields. The request's `tool_choice` has to be `auto` or `none`, as no other option is supported. The other three are the sampling parameters `temperature`, `top_p`, and `top_k`, which are limited for as long as thinking is on. These constraints come with extended thinking, the deprecated feature set through `budget_tokens`.